**Automatic caching sets a single breakpoint**

Automatic caching, enabled on the Claude API by a top-level `cache_control` field, places exactly one breakpoint per request. A breakpoint marks the end of a cached prefix. One is not enough when a prompt has several stability boundaries, meaning points where content that changes rarely gives way to content that changes more often: tools that never change, context that changes daily, a conversation that changes per turn. Such a prompt needs explicit `cache_control` markers on the blocks at those boundaries.